**Withdrawing an attestation and passing the right beta value**

To withdraw a policy attestation on a beta user profile, a caller set its value to null; otherwise the value was an object. Because Anthropic Python SDK 2.18.0 (2026-12-07) stopped sending a default beta value for this resource, both reads and writes of attestations needed `platform-efs-attestation-2026-11-05` passed explicitly. The eligibility list methods were the exception and supplied it on their own. The field holding these values is `policy_attestations`.